An astronomy app plans observing nights: Claude Opus 5.6 thinks through the targets, calls a moon-phase tool, and continues once the result arrives. Wanting that reasoning reused cheaply, the developer plans to attach `cache_control`, the prompt caching marker, to each thinking block.

The Claude Messages API does not allow thinking blocks to be marked explicitly with `cache_control`. They get cached another way, as part of the request content, when the app makes a later call that carries tool results. Tool use is the common case, since the app passes the thinking blocks back to continue the conversation.

So the developer returns the assistant turn, with its thinking block and `tool_use` block, followed by the moon-phase result. This caching behavior occurs even without explicit `cache_control` markers.